A personal-shopping assistant uses raw HTTP to call the Claude API. To save effort, its developer attached the same two beta names to every agent-related request. Calls to `/v1/memory_stores` now fail with a `400` error. The failing header is:

```http
anthropic-beta: managed-agents-2026-04-01,agent-memory-2026-07-22
```

These are endpoint-specific beta headers, values that certain experimental APIs require on each request, and they cannot always be combined. On memory store endpoints, `agent-memory-2026-07-22` replaces the Claude Managed Agents value `managed-agents-2026-04-01`. A request carrying both gets a `400`.

For `/v1/memory_stores` and its sub-resources on the Claude API, he drops the Managed Agents name and sends:

```http
anthropic-beta: agent-memory-2026-07-22
```

Switching to a Claude SDK also avoids the clash, since the SDK picks the correct header for each endpoint automatically.